The owner of a family manufacturing business is weighing a sale and asks his adviser what buyers have paid for similar companies. The adviser wants to present past deals on one slide.

That is a transaction comparables slide. The pitch-deck skill of the Pitch Agent plugin, in Anthropic's anthropics/financial-services GitHub repository, describes its typical contents in the content mapping reference `slide-templates.md`. First comes a transaction table with date, target, acquirer and deal value. Next are two valuation multiples, EV/Revenue and EV/EBITDA, where EV is enterprise value. Summary statistics for the multiples follow: mean, median, high and low. Last is an implied valuation for the subject company, here the manufacturer.

The adviser needs the deal details, the multiples and the manufacturer's own metrics for the implied valuation. These contents are typical, and the template in use decides the actual structure.